# Briefing: who holds Claude API trace data after OpenTelemetry export

OpenTelemetry export lets the Claude API emit a span for every model request and every tool use that it runs, across Messages API requests and Managed Agents sessions. An organization receives the spans by adding a *destination*, which identifies an observability platform's OTLP endpoint. This briefing follows the data.

## The handover

Adding a destination causes Anthropic to send traces of your organization's Claude Platform activity to the third-party provider's OTLP/HTTP endpoint that you named, in accordance with your provider terms and access controls. From the moment of delivery, the service that you chose holds the data. It is then outside Anthropic, and that service's retention and access controls govern it.

## Zero data retention

The export feature is eligible for zero data retention (ZDR), with these qualifications:

- Restrictions apply to Covered Models.
- A span's ZDR eligibility equals the eligibility of the feature that produced it.
- HIPAA organizations can export metadata.
- SDK spans take a separate route, going straight from your environment to your exporter.

## Settings that shape what is sent

Two fields on each destination in the Claude Console determine what the provider receives. **Span content**, found in the **Traces** section, is either **Metadata only** or **Full content**. **Workspaces** selects the workspaces whose spans flow to the destination: **All**, **Selected**, or **All except**. For instance, a destination set to **Metadata only** and **Selected** receives metadata-mode spans from the workspaces that you picked.